The roi-attribution skill, part of the partner-built Common Room plugin for Claude, adds two data-quality checks to opportunity counts. First, opportunities with a $0 or blank amount are reported separately. Second, Claude compares created timestamps across opportunities. When several were created in the same second, the skill treats them as a bulk import or migration, which makes "created after the action" weak evidence that a rep's action preceded a real deal.